Client-side fallback is the retry that a Claude SDK performs on another model after a request is refused, adding the second model's events to the stream already open. With Claude Haiku 5.5 it has a limit: it retries only some of the refusals that occur in a stream. A refusal here means a Messages API response that a safety classifier stopped, ending with `stop_reason` `"refusal"`. The client-side fallback reference lists the refusals that are retried for each SDK.